**The `role` key and union matching in Anthropic Python SDK v2**

`role` determines which member of the `MessageParam` union a Claude message dict matches in Python SDK v2. When its value is a variable that could hold more than one role, the dict fits none of the members. This is a type-checking issue only. Branching so that every dict has a literal role resolves it:

```python
def to_message(role: Literal["user", "assistant"], text: str) -> MessageParam:
    if role == "user":
        return {"role": "user", "content": text}
    return {"role": "assistant", "content": text}
```